# Lab exercise: from a Python script to a reported Inference hooks verdict

**Prerequisites:** a Claude Enterprise organization (Inference hooks exist only there), its administrator, and a host you control.

**Aim:** have Anthropic call your AI security server, the HTTPS service that returns verdicts, and see the result in **Test connection**.

**Part 1: the server.** Save this as `server.py` and start it with `python server.py`.

```python
from http.server import BaseHTTPRequestHandler, ThreadingHTTPServer


class VerdictHandler(BaseHTTPRequestHandler):
    protocol_version = "HTTP/1.1"

    def do_POST(self):
        self.rfile.read(int(self.headers.get("Content-Length", 0)))
        verdict = b'{"action": "allow"}'
        self.send_response(200)
        self.send_header("Content-Type", "application/json")
        self.send_header("Content-Length", str(len(verdict)))
        self.end_headers()
        self.wfile.write(verdict)


ThreadingHTTPServer(("", 8000), VerdictHandler).serve_forever()
```

The first line of `do_POST` drains the body, since a transcript can run to megabytes. Setting `protocol_version` to `"HTTP/1.1"` leaves the connection open from one verdict to the next.

**Part 2: exposure.** The script listens on port 8000 without TLS, so publish it at a public `https://` URL, for instance behind a TLS-terminating reverse proxy. Two shortcuts fail:

- Tunnels such as ngrok are blocked by Anthropic's network policy. Use a domain you control.
- `localhost` or an IPv6 address as the URL's host is refused, and private, loopback and carrier-grade NAT ranges are refused at connect time. The host needs a publicly routable IPv4 address, and Anthropic uses it even if the host has IPv6 addresses too.

**Part 3: the test.** The administrator sets the URL as the endpoint and runs **Test connection**, which should report allow.

**Caution:** this handler approves every request, unsigned ones included. Add signature verification before you enforce.